**I came across Drata in the Claude marketplace and I'm trying to work out its scope. Is it only about vendors, or does it go wider than that?**

It goes wider. Drata's listing in the Claude marketplace says that Drata's MCP server allows automating all aspects of GRC, and that this happens directly inside the Drata platform. The listing describes the coverage as the full lifecycle of eight kinds of things: controls, policies, risks, evidence, frameworks, vendors, personnel, and devices. Vendors are therefore one area among eight. The tool names show the same spread: alongside `Drata_listVendors` there are `Drata_createControl`, `Drata_listPolicies`, `Drata_createRisk`, `Drata_listEvidence`, `Drata_listPersonnel` and `Drata_listDevices`.